The Verification Portal comes up for organizations with user profiles on the Claude API when an end customer wants to use an Anthropic program through the organization's platform. An end customer is a customer who uses Claude through that organization's product or platform. The Cyber Verification Program is one example of such a program. The organization's part is to send the end customer a link to the portal.